**Progressive reveal in MCP Apps**

Revealing complexity progressively is an interaction pattern for MCP Apps, the interactive interfaces that appear within Claude's conversational flow. It means showing complexity only when users need it. Display modes give one way to apply the pattern: the inline card, which appears in the conversation itself, might show a summary, and fullscreen mode can offer the detailed view for a user who wants more.